**Changing some fields of an external key config without resending the rest**

Altering part of an external key config in the Claude API does not require sending the whole config again, because fields left out of the request keep their current values. The reference puts it this way: "Partially update an external key config. Omitted fields are left unchanged." The call is a `POST` with the config's ID in the path.

```
POST /v1/organizations/external_keys/{external_key_id}
```

Among the beta External Keys endpoints, this one is called Update External Key.